**Q: My browser popped open when Claude Code published an artifact. Can I stop that?**

Yes. The first time Claude Code publishes an artifact (a live, interactive page at a private claude.ai URL), two things happen: Claude prints the URL, and your browser opens to the new page. To prevent the browser from opening, set this variable in your environment:

```text
CLAUDE_CODE_ARTIFACT_AUTO_OPEN=0
```

The variable's job is to hold back that automatic browser launch. When you do want to look at the page, pressing `Ctrl+]` in Claude Code reopens the session's most recent artifact.